# Worked example: moving a Helm MCP tunnel to a new self-supplied CA

A team runs a Claude Enterprise MCP tunnel named `mcp-tunnel` and supplied its own certificate authority (CA) and key. In `values.yaml`, `certificates.caSecret` is `tunnel-ca`. An Owner has already added the new CA to the tunnel. The team repeats the following in each cluster.

From the directory holding the new `ca.crt` and `ca.key`, it creates a Secret under a new name, here `tunnel-ca-2`:

```bash
kubectl -n mcp-tunnel create secret generic tunnel-ca-2 \
  --from-file=ca.crt --from-file=ca.key
```

It records `tunnel-ca` as the old name and sets `certificates.caSecret` to `tunnel-ca-2`. Next it forces setup at the recorded chart version and digest. This puts the new certificate in service, and `helm rollback` won't reverse it.

```bash
helm upgrade mcp-tunnel \
  oci://us-docker.pkg.dev/anthropic-public-registry/charts/tunnel:<chart-version>@<chart-digest> \
  -n mcp-tunnel \
  -f values.yaml \
  --set setup.force=true
```

An Argo CD install would instead run one full sync with `setup.skip: false` and then return it to `true`.

The team verifies the stored certificate against the new `ca.crt` and restarts:

```bash
kubectl -n mcp-tunnel get secret mcp-tunnel -o jsonpath='{.data.tls\.crt}' | base64 -d |
  openssl verify -no-CApath -no-CAstore -CAfile ca.crt &&
  kubectl -n mcp-tunnel rollout restart deployment/mcp-tunnel &&
  kubectl -n mcp-tunnel rollout status deployment/mcp-tunnel
```

Suppose one cluster doesn't print `OK`. The team revokes nothing, corrects any setup error and repeats the issuing step, leaving `tunnel-ca` in its records as the old name. After `OK`, it waits until the rollout ends and `kubectl -n mcp-tunnel get pods -l app.kubernetes.io/component=gateway` lists no old pod.

Returning is possible while the old CA is active with more than 90 days left. The team would set `certificates.caSecret` to `tunnel-ca`, run setup, and repeat the check and restart with the old `ca.crt` before anyone revokes the new CA. It would leave the old CA unrevoked, revoke the unused certificate and delete `tunnel-ca-2`.